**What the Claude API returns after deleting a file**

*Q: I'm defining a response type for file deletion in the Claude API. What fields come back, and can I count on all of them?*

A: The Delete File endpoint (`DELETE /v1/files/{file_id}`) returns a `DeletedFile` object with two fields. The first, `id`, is a string with the ID of the deleted file. The second, `type`, gives the deleted object type. It is optional, so declare it that way in your type definition. For file deletion its value is always `"file_deleted"`, which is also its default.

```json
{
  "id": "file_011CNha8iCJcU1wXNR6q4V8w",
  "type": "file_deleted"
}
```

A type with a string `id` and an optional `type` fixed to `"file_deleted"` describes the whole object.